`UserProfileEnrollEndUserAction` is an object in the Action URLs part of the Claude API's user profiles. It means that the end-user the profile represents enrolls in a program. The object carries this `type` value:

```
type: "enroll_end_user"
```

It is the variant listed for `UserProfileAction`, the type describing the action taken by the person who opens an Action URL, which is a link that sends the profile's end customer to the Verification Portal.